A game studio's tools team reports that its Claude Code sessions behave as if their access rules vanished, while other teams see no change. The administrator wants to know what happened.

Those rules come from a Claude Code agent proxy profile, a named, reusable bundle of access policy that administrators bind to parts of the organization. The Compliance API feed, `GET /v1/compliance/activities`, records its life cycle. `ccr_agent_proxy_profile_bound` applies the policy to Claude Code sessions in a scope, and `ccr_agent_proxy_profile_unbound` removes it from sessions in that scope. `ccr_agent_proxy_profile_deleted` removes the policy from everything the profile was bound to. `ccr_agent_proxy_profile_created` and `ccr_agent_proxy_profile_updated` cover creation and configuration changes. Since an unbinding affects one scope and a deletion affects all bound scopes, he checks the unbinding events first.